Claude in Chrome conversations react differently to user deletion depending on their kind. A captured local session, which ran on the user's machine, remains in the Compliance API after the user deletes the conversation or the scheduled shortcut (a saved prompt run on a schedule) that started it. For a remote session or a chat, the API stops returning message content once the user deletes it. Retention can also remove conversations before export, so Claude Enterprise organizations should run the export on a regular schedule.